# Reading a retry's `usage` block line by line

Suppose a cached conversation was refused and your code retried it on another model with a fallback credit token, using the Messages API beta `fallback-credit-2026-07-01`. The retry returned this:

```json
{
  "usage": {
    "input_tokens": 32,
    "cache_creation_input_tokens": 0,
    "cache_read_input_tokens": 100000,
    "output_tokens": 264,
    "fallback_credit": { "status": { "type": "redeemed" } }
  }
}
```

Begin at the bottom. The `fallback_credit` entry is the API's report on the token, and `redeemed` says that the credit applied.

Next, take the two cache counters as a pair. Every model keeps a separate prompt cache, so a retry on a new model writes the conversation there, and writes cost more than reads. Redemption shifts the credited tokens out of `cache_creation_input_tokens` and into `cache_read_input_tokens`, which is why the values are 0 and 100000.

The 32 input tokens and 264 output tokens got no discount. The credit reaches only what the refused request read from the cache, and the refusal itself is billed as usual too.

This block is especially useful if you send the token as `{"token": token, "mode": "best_effort"}`. That form suits cases where delivering an answer outranks the savings, because a failed token yields a normal-price response. A successful reply therefore doesn't prove that you got the discount, so look for `redeemed`. If you prefer to catch a rejected token and decide in your own code what happens next, send the bare string, which produces a 400 error on failure.